A pottery-studio chain's Java service writes class descriptions progressively from many code paths, and the developer wants one place to decide which threads handle that incoming text. The plan is to create a small fixed pool and reuse it for all of the client's background work.

The Anthropic Java SDK's client-wide setting for async stream handlers is `streamHandlerExecutor` on the builder:

```java
AnthropicClient client = AnthropicOkHttpClient.builder()
    .fromEnv()
    .streamHandlerExecutor(Executors.newFixedThreadPool(4))
    .build();
```

The reuse part of the plan is a mistake. `completionExecutor` sets the executor that starts async requests and processes their responses, and it should not get the same bounded executor. Every async stream holds a `streamHandlerExecutor` thread until that stream ends. With a shared bounded pool, a few streams could take every thread and delay all other async calls.